**Materials are picked. Can Claude help with the order of work and delays?**

Yes. Claude can use your renovation spreadsheet to map out the actual installation sequence and help you understand each step. Ask it what happens first, what can't start until something else is finished, and where contractors typically wait on each other.

You can also test a delay against the schedule. One example question is, "If my cabinet delivery is delayed by three weeks, what does that do to the timeline?" This works as a follow-up prompt in the conversation where Claude built the spreadsheet of your style and material choices.